An operations engineer is preparing a terminal session so that a colleague can test a retrieval prototype, and she needs to know which credentials to have ready. For the Retrieval Augmented Generation (RAG) cookbook in Anthropic's claude-cookbooks repository, there are two API keys, and both are supplied as environment variables.

The cookbook's evaluation README says that these variables must be defined before running the Promptfoo evaluation:

```
export ANTHROPIC_API_KEY=YOUR_API_KEY
export VOYAGE_API_KEY=YOUR_API_KEY
```

In each line, `YOUR_API_KEY` is a placeholder that she replaces with the real key. With `ANTHROPIC_API_KEY` and `VOYAGE_API_KEY` both set, her colleague can run one of the two evaluation commands from the `evaluation` directory, either for end-to-end performance or for the retrieval system in isolation.